**We've always paid influencers a flat fee per post. I assumed a Hermoso creator campaign works only that way too. Is that right?**

No, paying per post is just one of the choices. The Claude marketplace listing for the Hermoso Creators & Affiliates plugin says that creator campaigns pay creators for posts under any of three payout models. The first pays per 1,000 verified views, so the unit counted is views. The second pays per approved post, which is the closest match to your current arrangement, with the condition that the post has been approved. The third pays creators from a pool. Choosing among these three is one of the steps in setting up a Hermoso creator campaign.